Access, rather than capability, separates two models on the Claude API. An organization that hasn't been verified through one of Anthropic's verification programs can still get the same capabilities by calling the model open to all Claude API customers: Claude Fable 5.2, with the ID `claude-fable-5-2`. An organization verified through such a program, the Cyber Verification Program for example, can also use Claude Mythos 5.2, with the ID `claude-mythos-5-2`.